**`enforceAvailableModels` with and without an `env` block in Claude Code**

`enforceAvailableModels` extends Claude Code's `availableModels` allowlist to the Default option, and it is enough without an `env` block when the goal is only to restrict model families. It becomes one half of a pair when an admin also needs to pin which version a permitted alias such as `sonnet` resolves to. In that case, add `env` with the alias variable:

```json
{
  "availableModels": ["claude-sonnet-5", "haiku"],
  "enforceAvailableModels": true,
  "env": {
    "ANTHROPIC_DEFAULT_SONNET_MODEL": "claude-sonnet-5"
  }
}
```